Bugs that Graphite's team hadn't realized were bugs turned up in its own test dataset when a newly released model was evaluated, and performance on the team's evaluations skyrocketed, Lead AI Engineer Alyssa Baum said. That model was Claude 3.5 Sonnet. Anthropic's case study on Graphite calls the release a decisive breakthrough for the company's code reviewer and says A/B testing confirmed Claude's superior performance.